**Separate opt-ins for vaults, deployments and multiagent?**

*I assumed each Claude Managed Agents feature ships behind its own beta flag. We plan to use Vaults, Deployments and Multiagent. How many flags am I collecting?*

For those three, just one. Managed Agents is in beta, and the header value `managed-agents-2026-04-01` enables this whole set of features:

- Agents, Environments and Sessions
- Events, Session Resources and Session Threads
- Outcomes and Multiagent
- Vaults and Credentials
- Deployments

Memory Stores are the piece it doesn't cover. Memory store endpoints take `agent-memory-2026-07-22` in its place, and a memory store request that carries both values returns a 400. If your plan later grows to include memory stores, that is the point where a second header value comes in.